**Q: I assumed the Centralized Management setup event in the Claude Compliance API only fired with `started` and `completed`. Today I got `nominee_added` and my parser crashed. What else can show up?**

The enum is larger than those two. On `parent_organization_centralized_management_setup_updated`, returned by `GET /v1/compliance/activities`, the `action` field describes how the parent organization's setup changed and can hold any of ten values:

- `abandoned`
- `child_joined`
- `completed`
- `force_approved`
- `nominee_added`
- `nominee_removed`
- `nominee_role_changed`
- `restarted`
- `started`
- `unspecified`

The three `nominee_` actions concern the proposed administrators, and on those events `nominee_account_id` identifies the administrator involved. Add handling for all ten, including `unspecified`, so that your parser accepts every defined value.